One line in a karaoke bar's song-request service puzzles its new maintainer. The requirements file lists a small networking add-on that no module seems to import. The service calls Claude asynchronously, and the `anthropic` Python SDK is being upgraded from 0.x to 1.x.

Besides the `anthropic` entries in manifests and lockfiles, the upgrade looks for a second pin: `httpx-aiohttp`, also spelled `httpx_aiohttp`.

```bash
rg -n -F -e "anthropic" -e "httpx-aiohttp" -e "httpx_aiohttp" requirements.txt
```

What happens next depends on why the pin exists. If it is there only so that `DefaultAioHttpClient()` works, it is removed, because in 1.x the aiohttp transport ships inside the SDK and the `aiohttp` extra installs only `aiohttp`. The extra itself is unchanged, so `anthropic[aiohttp]` keeps its spelling. The maintainer also regenerates the lockfile with the project's own tool.